A client inherited a large block of shares from her father and has asked that it never be sold. Her advisor wants the write-up of upcoming portfolio changes to show that this wish was respected. Section 6 of the Rebalance Rationale Memo, a template in Anthropic's Claude for Financial Advisors plugin, exists for such limits and is titled Client Restrictions Honored.

The template suggests what to list: ESG screens (environmental, social and governance filters), concentrated or legacy positions, lockups, and other restrictions. The inherited shares fit as a concentrated or legacy position. For a household with no restrictions, the section states "none on file" instead. Since the memo is marked as a Claude draft for advisor review, the advisor checks that the inherited holding appears there before completing the approval table.